A mapping startup prototyped its tile-rendering agent directly against Anthropic's API, letting Claude ask for shell commands. Now the company is choosing among AWS, Google Cloud and Microsoft for production and worries that shell access might be unavailable or still in preview on some of them.

The bash tool, through which Claude requests commands that the application runs itself, is stable on each of these platforms:

- Claude API
- Amazon Bedrock
- Amazon Bedrock (bedrock-runtime)
- Claude Platform on AWS
- Claude Models on Google Cloud (Anthropic managed)
- Claude Models on Google Cloud (Google managed)
- Microsoft Foundry

Its current version is `bash_20250124`. Because it is a client tool, the bash session belongs to the startup's application whichever platform serves the model.